The IT administrator at a regional furniture retailer manages how staff use Claude with the company's other software. She hears that employees can now open an entire connected tool inside Claude and have Claude change pages, rows, and files in it. Her first question is whether she has a new set of controls to learn.

Anthropic's changelog answers this for the update that lets interactive connectors open the whole tool in Claude, beside the conversation or in full screen where the connector supports it. Admins can restrict a connector's tools the same way they did before the update. If she wants to limit which of a connector's tools are available, she follows the process she already uses. On the user side, employees approve Claude's changes in an open tool the same way they approve a connector's actions.